Temperatures, running times, savings, sales, visitors, prices and the growth of a puppy are all named as subjects for a line graph in the description of one plugin component in the Claude marketplace. They illustrate the situation that the component is meant for: a person holds numbers and wishes to view them in graph or chart form. The component is graph-maker, included in Pagespool's Graph Maker plugin.